# Worked example: a new engineer meets the team's auto mode rules

Priya joins a team whose administrator distributes Claude Code configuration through managed settings. She works in the CLI in auto mode, where a classifier reviews tool calls instead of prompting her for routine permissions.

**Step 1: Claude mentions a rule.** While planning a database task, Claude quotes the rule "Never run database migrations outside the migrations CLI, even against dev databases". This is expected. Auto mode lets Claude read deny rules so that it can avoid actions that would be blocked. The administrator placed that sentence in `autoMode.soft_deny` in managed settings. Both `soft_deny` and `hard_deny` entries under `autoMode` are readable when they sit in managed or user settings. So are `permissions.deny` entries from managed, user, or project settings.

**Step 2: she looks the rule up.** Priya types `/permissions` and opens the **Auto mode** tab, which lists classifier rules and `environment` entries with no settings file involved. The tab is there because auto mode is available to her session; otherwise it would be absent.

**Step 3: she tries to edit it.** The migration rule is read-only, as is every entry that originates in managed settings or in the `--settings` flag.

**Step 4: she adds her own.** On the same tab she adds a `soft_deny` rule for a risk in her own project. Claude Code saves it to `~/.claude/settings.json`, the destination for every change made there.

**Step 5: she checks the wording.** Her first draft contained a database password to identify the instance. She rewrites it to name the database instead, since Claude can repeat rule text in a reply and secrets do not belong there.